The Claude Console for Claude Models on Google Cloud (Anthropic managed) opens from the Google Cloud console: go to Claude Platform, select your project, select **Anthropic managed** and click **Open Claude Console**. Do this before following Console links, because each opens in the Anthropic organization your browser is signed in to. Under **Settings** > **Organization**, the **Google Cloud project number** row must show the project's number, not its ID. When the row is absent, you are probably in another organization.